**Rapid bursts of messages between Claude Code sessions**

Each Claude Code session's inbox accepts only so many cross-session messages in a quick burst. Once Claude's sends to another session on the same machine reach that point, Claude Code refuses the next one and the recipient gets nothing from it. Claude normally recovers unaided, either by batching the remaining content into one message or by waiting before it sends more. Step in when your own prompt caused the burst, and ask for the rest as one message. The sender's tool result, not a terminal banner, carries the refusal `Too many messages to this session just now`.